A random drawing was the method Anthropic announced for selecting in-person attendees of its 2026 developer conference, where space was limited across San Francisco, London and Tokyo. People could apply starting March 18, 2026, and applicants were to hear back in early April. This process applied to in-person attendance at Code with Claude.